The ONCALL.md template in Anthropic's On-Call Kit (anthropics/oncall-kit) sets a boundary on what the kit covers. It says the kit plugs into a team's existing incident-management process and does not replace it. Incident severity levels, incident command and stakeholder communications remain part of that process, and the template has a placeholder for a link to the team's incident process or severity definitions. The policy also states that Claude never runs an incident and never communicates to stakeholders beyond the on-call channel.